A sanity check in a plant nursery's labeling pipeline throws an exception whenever one job shows over a thousand helper conversations. The developer assumed such a count was impossible.

The assertion is wrong for Claude Managed Agents. In dynamic workflows (beta), a workflow is a program the agent writes to run many agents, and a workflow run executes it. The 1,000 limit counts agents that the workflow starts over the run's whole life. Threads are a different count: the server can run a failed agent again on a new thread, so a run might have more than 1,000 of them.

The developer should drop the check and treat a run ending with `thread_limit_error` as the sign that the workflow asked for too many agents. Comparing the count against the session's child-thread limit is also a mistake, because a run's threads are exempt from it.